A checkpoint instruction tells Claude Fable 5 when to stop for the user during a long-running workflow. It can be short, and it does not need to list every possible case:

```text
Pause for the user only when the work genuinely requires them: a destructive or irreversible action, a real scope change, or input that only they can provide. If you hit one of these, ask and end the turn, rather than ending on a promise.
```

With this wording, pauses are reserved for points where the model actually needs you.